Named profile authentication (`inferenceBedrockProfile`) in Claude Desktop on 3P with Amazon Bedrock uses an AWS named profile and requires AWS CLI v2. At first launch, the app shows a welcome screen if the AWS SSO cache is fresh. Otherwise it prompts in-app and runs `aws sso login` for the user, which opens the browser. When the IAM Identity Center session expires, the app prompts in-app and runs the command again.